**Q: I want a $50,000 cap, so I wrote `amount = "50000"` in my `anthropic_beta_spend_limit`. That's dollars, right?**

No. In the Anthropic Terraform provider's `anthropic_beta_spend_limit` resource, `amount` is counted in the minor unit of your organization's billing currency, which for USD means cents. The value "50000" therefore caps spend at $500.00, not $50,000. The argument is a String, and it must hold a non-negative integer written in decimal, so "500.00" is not the expected form. To confirm which currency the number is measured in, read the resource's read-only `currency` attribute. It returns the ISO 4217 code of the organization's billing currency, and that currency is the unit for `amount`.